The amendment-history skill, part of the commercial-legal plugin in Anthropic's claude-for-legal repository, treats its output as inheriting the privilege and confidentiality status of the base agreement and amendments it reads. It tells Claude to prepend the work-product header from the `## Outputs` part of `~/.claude/plugins/config/claude-for-legal/commercial-legal/CLAUDE.md` to every output. The output is to be distributed only within the privilege circle and stored where privileged materials live, and the header is to be stripped before any external delivery.